**Q: How can I tell whether Claude Code actually started in screen reader mode, and what switched it on?**

Listen to the first line Claude Code prints. When screen reader mode (the plain, linear text interface for tools such as VoiceOver and NVDA) is on, that line confirms it and names the method:

- `[Screen Reader Mode: on via flag]` comes from the `--ax-screen-reader` flag.
- `[Screen Reader Mode: on via env]` comes from the `CLAUDE_AX_SCREEN_READER` environment variable.
- `[Screen Reader Mode: on via settings]` comes from the `axScreenReader` setting.

The line also helps when you want the mode off, because you reverse whichever method turned it on.